Error handling that treats a result of 0 as a failure can misread Zoom SDK results, because 0 is often the enum value for success. In the Meeting SDK example, the two values look like this:

```cpp
SDKERR_SUCCESS = 0  // This is success!
SDKERR_UNKNOWN = 1  // This is an error
```

Checking the SDK's enum values avoids the mistake. The warning and the example both come from the "Known Limitations & Quirks" reference in the partner-built Zoom plugin, found in Anthropic's knowledge-work-plugins GitHub repository.